A procurement analyst is filling in a spreadsheet that compares automation tools, and one column asks how many apps each tool connects to. For one entry he finds two different figures on the same page and cannot tell which belongs in the cell.

The entry is the Zapier plugin in the Claude marketplace, at claude.com/marketplace/plugins/zapier, and its listing does give two numbers. The headline description reads "Automate workflows across 10,000+ apps." The body text further down reads "Connect 8,000+ apps to your AI workflow." The listing does not explain the gap between 10,000+ and 8,000+. An accurate spreadsheet entry therefore records both figures with their locations: 10,000+ apps in the headline description and 8,000+ apps in the body text, each attributed to the Zapier plugin listing.